Last month a refresh fixed it; today it doesn't. A developer at a crossword app wonders why the same notice about unloaded text behaves differently.

The message "This attestation may have a comment that couldn't be loaded." on the Security posture page in claude.ai has more than one cause. An attestation is the value that a member saves on a control.

In one case, the page could not load the comments for that member. A reload can end the message, and another member might load the page without it.

In the other, the page cannot load one stored comment. All of an organization's comments load together, so every member then gets the message. A reload might not end it, and the page does not indicate which comment is at fault. He should not clear attestations to hunt for it; if reloading fails, he contacts the Anthropic account team.